With tldraw, a drawing plugin on the Claude marketplace, the user can edit a drawing after it has appeared. Its listing says that the AI sees those changes in real time. The AI can then do three things with the edits: build on them, refine them, or use them as a starting point for other tasks.